**A logging helper of ours branches on `isinstance(obj, httpx.Response)`. Which lines like this should I search for when moving to `anthropic` Python SDK 1.x?**

Search for `isinstance` checks and type annotations that name `httpx.Response`, `httpx.Request`, `httpx.Headers` or `httpx.URL` and that apply to objects received from the SDK. In 1.x those objects are types from `httpx2`, the fork of `httpx` that the SDK now uses, so the names become `httpx2.Response`, `httpx2.Request`, `httpx2.Headers` and `httpx2.URL`.

```python
import httpx2

def is_sdk_response(obj) -> bool:
    return isinstance(obj, httpx2.Response)  # was httpx.Response
```

Those are the only edits required in code that consumes the SDK's HTTP objects. The `httpx2` types have the same attributes as the `httpx` ones, so attribute reads stay as they are.